A translation-agency founder has changed her agent's instructions and wants to know whether the new version is safe to put on its schedule. The launch-your-agent skill for Claude Code (anthropics/launch-your-agent) answers with evals for her Claude Managed Agents build. Her real past cases form the golden set, the reference examples for testing. Case 1 is used as the build input and the rest are held back. A rubric serves as the grader for each run. Had she arrived with no past cases, the day's verified output would have been saved as case 1 at close. The rule for her present question is direct: re-run the evals before promoting a new agent version to the deployment.